The only database specialist at a chain of garden centres spends her afternoons turning managers' questions, such as which stores sold the most compost last April, into queries. She would like the managers to ask in plain English, provided she can check that the generated queries are correct.

The Claude Cookbooks guide "Text-to-SQL with Claude", in the `capabilities` directory of anthropics/claude-cookbooks, covers both halves. For generation, it shows how to produce complex SQL queries from natural language using prompting techniques, self-improvement, and retrieval-augmented generation (RAG), a way of giving Claude domain-specific knowledge.

For checking, it explores how to evaluate and improve the accuracy of the generated SQL. Its evals, meaning tests of the output, check syntax, data correctness, row count, and more. She can therefore test both whether a query is well formed and whether it returns the right data.